Guarding a Zoom OAuth redirect against cross-site request forgery (CSRF) starts with a random value created before the redirect happens. That value is kept in the session and checked again on the callback. The value is the OAuth state parameter, and this generate, store and verify sequence is what the zoom-oauth skill recommends. The skill belongs to the partner-built Zoom plugin for Claude in the anthropics/knowledge-work-plugins GitHub repository.